The dynamic workflow feature of Claude Managed Agents (beta header `managed-agents-2026-04-01`) lets an agent write a workflow and start a run from it. That written workflow is absent from the Claude API's output: it appears on no stream and at no endpoint. Two kinds of related information are readable. One is the names and descriptions of the run and its phases. The other is what the workflow gave each thread of the run, a thread being one agent's context-isolated event stream. The full text comes only from asking the agent.